**Three ways to narrow a new Claude Tag credential**

Claude Tag offers three routes for giving a new credential less reach than all of Slack. Connecting it from a workspace's or channel's page limits it to that one place from the start. Adding it from the **Claude's connectors** tab and then restricting it on its page suits a credential meant for some channels, though a service's first credential added this way is on everywhere as soon as it is saved. Adding it to a new bundle keeps it off everywhere until the admin chooses where it applies.